**Q: New to these concept-map playgrounds. How do I mark how well I know each concept, and how do I say what kind of link joins two of them?**

The concept-map template of the playground skill, in Anthropic's Playground plugin (anthropics/claude-plugins-official), gives each of these its own control. A node is one concept on the map, and its knowledge level is set with a click-to-cycle button in the sidebar list. Clicking steps through Know → Fuzzy → Unknown. An edge is a connection between two nodes, and its connection type is chosen with a selector before you draw it. The template's example types are calls, depends on, contains and reads from. To record that one module reads from another, you would pick "reads from" first and then draw the edge.